**Connect workload** is the button that starts the setup wizard on the Claude Console's Workload identity page (`platform.claude.com/keys/workload-identity`). After the **AWS** tile is selected, the wizard walks through three steps of Workload Identity Federation (WIF): registering the issuer, creating a service account, and creating a federation rule. The wizard is optional, since the same values can be sent to the Admin API instead.